**Q: Were there any launch credits for Claude Ship, and what are the deadlines?**

Yes. When Anthropic launched Claude Ship, its product for reviewing, fixing, and approving pull requests, on November 23, 2026, it offered eligible Claude Enterprise organizations at least $10,000 in Claude Ship credits. Two time limits come with the offer. The credits must be claimed by January 15, 2027, and once claimed they must be used within 30 days. The 30-day period counts from the date of claiming, so an organization's window depends on when it claims. Terms apply to the offer, and it is addressed to eligible Enterprise organizations specifically.